**Building a configured Claude API client in Go**

Sending a request to the Claude API from Go starts with a client, and configuring that client with an explicit API key takes two imports. One is the main package of the Anthropic SDK for Go, `github.com/anthropics/anthropic-sdk-go/v2`. The other is the separate options package, `github.com/anthropics/anthropic-sdk-go/v2/option`, which provides `option.WithAPIKey`. The option is passed as an argument to the function that constructs the client, `anthropic.NewClient`:

```go
client := anthropic.NewClient(
	option.WithAPIKey("my-anthropic-api-key"),
)
```